# Decision Guide: Which Workflow Run Event Answers Your Question?

Clients of Claude Managed Agents (beta) can't see a dynamic workflow itself or the agent's calls that manage its runs. They follow a run through seven event types, each with a `workflow_run_id` field: `workflow_run.created`, `workflow_run.status_running`, `workflow_run.status_idle`, `workflow_run.status_ended`, `workflow_run.error`, `workflow_run.phase_started` and `workflow_run.phase_ended`. The id can be `null` on `workflow_run.error`, when no run was created. These events have no webhooks.

**"Is the run over?"** Use `workflow_run.status_ended`. It is always the last status event of a run, and its payload is `workflow_run_id` plus `result`. Don't use `workflow_run.error` for this. A failing run emits `error` first and `status_ended` afterward, with the same error in both, so tracking should continue until `status_ended` arrives.

**"How did it end?"** Read `result.type` on `status_ended`. The result takes one of these shapes:

```
{"type": "completed"}
{"type": "error", "error": {"type": ..., "message": ...}}
{"type": "stopped"}
```

`completed` means the workflow finished, which is not a sign that the work passed. The set of types can grow, so an unknown value should count as a run that ended some other way.

**"Did it resume after a pause?"** `workflow_run.status_running` answers this for pauses at the session budget, because it is sent again on each such resume. It is unreliable for interrupts: a resume after an interrupt might not send it, so don't block waiting for one.

**"Which phase just finished?"** Use `workflow_run.phase_ended`, which carries `workflow_run_id`, `workflow_run_phase_id` and `phase_started_id`. The last field pairs the end with its start. Prefer it to matching by position, since the API doesn't promise that phases run one at a time or in order.